`explore` is the interactive terminal UI of the Anthropic CLI (`ant`). At a terminal, when no `--format` is given, list and retrieve commands open it, and so does `stream` in versions before `ant` 2.17.0. On lists and streams, `explore` ignores three flags: `--transform` (GJSON extraction), `-r` (unquoted strings) and `--max-items` (cap on total results). For a list, pass `--format json` to stay out of it.

```sh
ant beta:agents list --transform '{id,name,model}' --format json
```